**Decision Guide: Does the RainFocus Connector Fit Your Event Team?**

Four questions help a team judge whether to add the RainFocus connector, which is listed in the Claude marketplace on claude.com.

**Do your events run on RainFocus?** The connector is for RainFocus-powered events, and it lets users manage their attendees, sessions, exhibitors, and meetings from Claude. The listing presents RainFocus as the enterprise platform for event marketing and management, one that powers large-scale conferences, trade shows, and field events.

**Does your account meet the requirements?** Two conditions apply. The RainFocus account must have Integration Suite access, and an MCP Profile must be configured. MCP Profiles is RainFocus's connectivity layer for AI agents. If either condition is unmet, that has to be resolved first.

**Do you need to analyze the program?** Teams that plan agendas can have Claude check session attendance and interest data in order to spot demand patterns across sessions. Claude can also identify scheduling conflicts, whether they arise across speakers or across sessions.

**Do the listed tools name the data you work with?** Seven tools carry `DataDump` in their names: `get_entityDataDump_attendee`, `get_entityDataDump_exhibitor`, `get_entityDataDump_session`, `get_boothDataDump`, `get_scheduleDataDump`, `get_interestDataDump`, and `get_exhibitorInterestDataDump`. Apart from these and a group whose names end in `_load`, five more `get_` tools are listed: `get_attribute_search`, `get_meetingProgram`, `get_rooms`, `get_sessionAttendance`, and `get_session_attendance`.

A team that answers yes to the first two questions meets the stated requirements. The last two questions indicate how closely the listed capabilities match the team's daily work.